An architecture firm's drawing review tool sends floor plans to several Claude models, and its developer wants to know how large a plan each model can take without shrinking it. He has one hardcoded ceiling for all of them.

The Claude API has two image tiers, and the model determines which applies. Each tier caps the long edge in pixels and the count of visual tokens, where an image costs `ceil(width / 28) * ceil(height / 28)` tokens.

| Tier | Models | Max long edge | Max visual tokens |
|---|---|---|---|
| High-resolution | Claude 4.7 and later models | 2576 px | 4784 |
| Standard | All other models | 1568 px | 1568 |

The single ceiling should become a lookup keyed by model. A request to Claude 4.7 or a later model uses 2576 and 4784, and a request to any other model uses 1568 for both limits.